Three questions get answered on every scheduled check of Anthropic's beta Access Transparency transparency log. Is the newest checkpoint validly signed and labeled with your origin? Does it extend the previously saved checkpoint with nothing but appends? And does each event on the Activity Feed match the log, shown by rebuilding its leaf, verifying an inclusion proof, and comparing events seen earlier with what was recorded then? The results, a fresh checkpoint plus progress, go into the file named by `--state`, where the following pass begins. That whole sequence is `axt-verify run`.